**In most APIs I've used, null means "remove this feature." Does nulling `workflows` work that way for a Claude agent?**

It does the opposite here. In Claude Managed Agents (beta), setting one item inside the `multiagent` block to `null` resets it to its default. For the `multiagent_20261001` type, dynamic workflows are on unless you disable them, so `"workflows": null` turns them on. This Python update enables them:

```python
client.beta.agents.update(
    agent.id,
    multiagent={"type": "multiagent_20261001", "workflows": None},
)
```

Use null when you want `workflows` back at its default. If the goal is to switch them off, null is the wrong value; a setting sent with a new `type`, such as `{"type": "disabled"}`, replaces the stored setting.